# Worked Example: A Generic Reviewer Agent Runs a Notebook Audit

This example uses Claude Managed Agents (beta) with the Python SDK on an Anthropic-hosted `anthropic_cloud` environment, the only kind that discovers repository skills. The goal is to audit a notebook without writing any audit logic into the agent.

**The agent.** It has the standard toolset and a general prompt, where `client` is `anthropic.Anthropic()`:

```python
reviewer = client.beta.agents.create(
    name="cookbook_reviewer",
    model={"id": "claude-sonnet-5-5"},
    system="You review notebooks in the repository mounted under /workspace. "
    "When the repository provides a process for a task, follow it.",
    tools=[{"type": "agent_toolset_20260401"}],
    betas=["managed-agents-2026-04-01"],
)
```

**The repository.** The session mounts the public `anthropics/claude-cookbooks` repository as a `github_repository` resource. Its `authorization_token` field holds a GitHub token, and for a public repository a fine-grained personal access token with public-repo read access suffices.

**The skill.** That repository ships `cookbook-audit`, so one mount supplies instructions, a reference file and a runnable script. Inside `.claude/skills/cookbook-audit/`, `SKILL.md` holds the frontmatter and instructions, `style_guide.md` holds the scoring rubric that the instructions point at, and `validate_notebook.py` is the script that they run.

**The request.** The user asks for a notebook audit against the cookbook style guide, along with a score.

**What follows.** The request matches the skill's description, which covers notebook reviews and audits. Under the read-then-follow protocol, `claude-sonnet-5-5` first opens the skill's `SKILL.md` with the built-in `read` tool. It then follows those instructions, which bring in the files shipped beside them: it reads `style_guide.md`, runs `validate_notebook.py`, and scores the notebook against the rubric.